**Q: To abort a slow MCP call I just send `notifications/cancelled`, right? Same thing everywhere?**

That signal is the stdio one. In revision 2026-07-28 of the Model Context Protocol (MCP), each transport binding defines its own way for a client to abandon an in-flight request. On stdio, the client sends a `notifications/cancelled` notification. On Streamable HTTP, the client closes the response stream of the request it wants to drop. What stays constant is the layer above: the protocol-level cancellation rules are the same on every transport. A client that supports both standard transports needs both mechanisms and picks the one matching the transport in use.